A database administrator at a university supports several research groups that run Spark on Oracle AI Data Platform Workbench. One group signs in to its Oracle Autonomous Database with a wallet, another has been told to use a token, and a third works with API keys. She needs to know whether one Claude Code add-on can help all three. The listing for the Oracle AI Data Platform Workbench Spark Connectors plugin, a Claude Code plugin in the claude.com marketplace, says its skills connect to the Oracle Autonomous DB family, named there as ALH, ADW and ATP. It lists three ways of authenticating to those databases: wallet, IAM-DB-Token and API-key. According to the listing, then, each of her three groups uses a method the plugin names, provided the token group's token is an IAM-DB-Token.